An office manager at a logistics company hears from a friend that Claude digs old threads out of the friend's Google inbox. She wants the same help finding a carrier's quote, but her company's mail all runs through Outlook.

Her friend is using Claude's Gmail connector, which is the wrong choice for her. That connector works by signing in to a Google account, and Claude accesses only data from the Google account that was connected. For an organization that uses Outlook for email, the Claude connector to look at instead is Microsoft 365.

The deciding question is which mail service the organization uses. Gmail users connect Gmail, which is available on every Claude plan, although on Team and Enterprise an Owner or Primary Owner must enable it first. The office manager should skip Gmail and turn to Microsoft 365.